An IT administrator has been copying the same Claude Code restrictions into dozens of repositories, one pull request at a time, because the security team wants one policy for the whole company. New repos keep appearing without it.

Claude Code's managed settings fit this job. Where a rule lives decides who it applies to: `.claude/settings.local.json` and `~/.claude/settings.json` cover one person, `.claude/settings.json` covers everyone working in one repo, and managed settings belong to the organization. They are the place for a security team's policy.

The administrator can deliver managed settings from any of three origins:

* The admin console
* MDM
* A `managed-settings.json` file

Managed settings have limits, so the administrator should check what a developer can still change before relying on them. The advice to keep enforced rules few holds at this scope too, since each hook or deny rule needs someone to maintain it.